**Enforcing rules on tasks and noticing idle teammates**

Naming conventions for tasks can be enforced at the point where the `TaskCreate` tool creates a task; the Claude Agent SDK hook event for that is `TaskCreated`. Demanding passing tests before a task closes takes a callback at the moment the task is marked completed, which is `TaskCompleted`. Reassigning work or sending a notice once a teammate goes idle relies on `TeammateIdle`. These three callback triggers require the TypeScript SDK and are absent from Python.